`configRecheckIntervalMinutes` sets how often a running Claude Desktop app re-checks its managed configuration for changes in third-party (3P) deployments. It accepts values from 2 to 30 minutes, and leaving it unset means 10 minutes. Version v1.46388.1 added the key on 2026-09-04; before that, the app checked every 30 minutes. A served value applies without a restart, and administrators can also set the key from device management.